Reviewing a cloud bill is recurring work, and the threshold for flagging a cost line, along with the exceptions already known to be okay, should still apply next month. In Claude Cowork's cost anomaly workflow, you get that persistence by taking the folder that holds your billing files and creating a project from it.